Structured outputs schema rules span four subjects on Claude Platform. Complexity limits are one. The remaining three are the JSON Schema features that are supported, the order of properties, and schema compilation. All four concern the schema passed in `output_config.format`, which structured outputs uses to shape Claude's response. The first of those three has a direct effect on requests: a schema containing an unsupported feature gets a 400 error back from the Claude API. The feature is stable on the Claude API, Amazon Bedrock, Claude Platform on AWS, Claude Models on Google Cloud and Microsoft Foundry, for supported models such as `claude-sonnet-5-6`.